**Handover checklist: inheriting a Python chat service built on Claude in mid-2025**

The service answers live customer questions in high volume through the Claude Python SDK. It has a hand-written tool loop and has not been touched for some time. These checks compare it with platform changes from September to November 2025.

1. **Find out which model it calls.** If it names a Claude Sonnet 3.5 model, it cannot work: those models were retired on October 28, 2025, and all requests to them have returned an error since. A reference to Claude Sonnet 3.7 also needs attention, because Anthropic announced that model's deprecation on the same date.

2. **Match a replacement to the workload.** Live chat is a real-time, high-volume job. Claude Haiku 4.5, launched on October 15, 2025, was presented as ideal for real-time applications, high-volume processing and cost-sensitive deployments requiring strong reasoning. At that time it was the fastest and most intelligent Haiku model, with near-frontier performance.

3. **Review the tool loop.** Since the code was written, the SDK gained tool helpers. They launched in beta on September 17, 2025 for Python and for TypeScript, offering type-safe validation of tool inputs and a tool runner for automated tool handling in conversations. Compare them with the custom loop, keeping in mind that they launched as a beta.

4. **Read the documentation at the right address.** A new documentation platform opened at platform.claude.com/docs on November 19, 2025, placing the docs side by side with the Claude Console. The earlier site, docs.claude.com, was set to redirect to it, so update any bookmarks in the handover notes.